Marisol runs IT for a design agency that just closed its old office and opened two new ones. She wants the set of network addresses her organization accepts to match the new offices exactly, with no half-updated state in between.

The Replace IP Allowlist endpoint of the Claude API, `POST /v1/organizations/ip_allowlist`, does this. It swaps the organization's IP allowlist, its list of address ranges, for a new list in one atomic write. Marisol must send every range she wants to keep, because any range the request leaves out is removed. The call does not turn enforcement on or off.

The endpoint belongs to the IP Allowlist API, which is in beta for Claude Enterprise and Claude Console organizations. Each request needs the header `anthropic-beta: admin-ip-allowlist-2026-10-22`.